A model allowlist only works if a disallowed request is turned away before the model runs. A review of how a project was used works from records that already exist. In a Claude Enterprise organization, the first job is prevention and belongs to Inference hooks, which stop a request ahead of inference. The second job is audit and belongs to the Compliance API, which retrieves data after the fact.